The disclosure requirement in the AI Contribution Policy of the Model Context Protocol (MCP) project rests on two reasons, and both concern reviewers. First, failing to disclose AI assistance is disrespectful of the time of the people who review the contribution. Second, it makes it difficult to determine how much scrutiny the contribution should get. The rule is not a rejection of AI tools, which the project welcomes and encourages when their use and its extent are declared.